Henrik, a platform administrator, is writing a report on how the agents in a Claude Managed Agents session have their tools set up. Until now he has asked each developer over chat.

He can read the settings from the beta List Session Threads endpoint (`GET /v1/sessions/{session_id}/threads`). In Anthropic's example response, the thread's `agent` object has a `tools` array, and it holds one entry of type `agent_toolset_20260401`:

```json
"tools": [
  {
    "configs": [],
    "default_config": {
      "enabled": true,
      "permission_policy": {
        "type": "always_ask"
      }
    },
    "type": "agent_toolset_20260401"
  }
]
```

The entry has a `configs` array, empty in this example, and a `default_config` object. There `enabled` is `true` and the `permission_policy` has the type `always_ask`. Henrik's script walks each thread's `agent.tools` and records those two values.